**I want to downgrade `acme/api` so Claude can only read it. Do I just add it to the Claude Tag Bundle's read-only list?**

That alone won't do, because the write access list (`repositories`) and the read-only list (`read_only_repositories`) can't overlap. Send both in a single update, with the repository moved. In Python, using the Claude Tag API (beta, Claude Enterprise organizations only):

```python
client = anthropic.Anthropic()

result = client.beta.organization.claude_tag.bundles.repositories.update(
    "capp_011CZkZjLP1cWxj5EtMmdgbq",
    repositories=["acme-labs/*", "acme/web"],
    read_only_repositories=["acme/api", "acme/docs"],
)
```

Moving a repository the other way also takes both lists. Check wildcards too: if an organization-wide `owner/*` entry covers the repository being made read-only, replace that entry as well. Here `acme-labs/*` stays because it doesn't cover `acme/api`.